**Before an upgrade, learn what is running**

Moving a Claude Enterprise MCP tunnel to a later release starts with knowing the current one, and the install method decides where to look. If the tunnel runs on Docker Compose, compare the image digests in the deployment directory's `.env` file with the digests published for each release. If someone installed it with `helm`, the chart version identifies the release, and this command prints it:

```bash
helm list -n mcp-tunnel
```